A small team runs both a code-review agent and a research agent, and they want each kind of session to get different network permissions. The claude-quickstarts NVIDIA OpenShell demo, as shipped, applies a single `policy.yaml` to every session. To choose a policy per session, the team sets `ON_WORK_HOOK` to a program of their own before running `./start.sh`.

From then on `on-work.sh`, the host script that runs once for each work item the poller claims, calls that program at four points: `admit`, `policy <file>`, `verify <file>` and `start`. The hook finds the poller's IDs in its environment. The environment key, the host credential that can claim any session queued to the environment, has already been removed by the time the hook runs.